A session in Claude Tag, the second generation of the Claude app in Slack, is the unit of work behind one conversation. Each Slack thread binds to one session, and that session is persistent. It is also shared: anyone in the channel can continue it by replying in the thread. The retired earlier Claude in Slack worked differently, spawning sessions per request.